Deloitte said in Anthropic's 2026 State of AI Agents report that enterprise AI programs succeed only if employees adopt new processes without regressing to old behaviors. That requires clear communication about how working with agents improves outcomes and the workplace experience, upskilling that goes beyond tool training, and incentives to participate in transformed ways of working. In Deloitte's view, agent deployment and human behavior change need to happen in tandem, and organizations must unify their workforce behind the transformation as well as their IT estate.